# Worked example: renaming a vault on Google Cloud (Anthropic managed)

**Task.** A team runs agents with the Managed Agents beta through Google Cloud (Anthropic managed). One of its vaults, which hold credentials for agents, needs the name "Billing tools".

**The route.** Update a Vault is `POST /v1/vaults/{vault_id}`, with the vault's unique string identifier as `vault_id`. On Google Cloud (Anthropic managed), that route follows a prefix on `claude.googleapis.com` that names the project, the location `global` and the workspace, and ends in `/invoke`.

**The body.** The `display_name` parameter, an optional string or null, carries the updated human-readable name. "Billing tools" is 13 characters long, within the permitted range of 1 to 255.

**The request.**

```bash
curl https://claude.googleapis.com/v1/projects/$ANTHROPIC_GOOGLE_CLOUD_PROJECT/locations/global/workspaces/$ANTHROPIC_GOOGLE_CLOUD_WORKSPACE_ID/invoke/v1/vaults/$VAULT_ID \
    -H 'Content-Type: application/json' \
    -H 'anthropic-version: 2026-10-21' \
    -H 'anthropic-beta: managed-agents-2026-04-01' \
    -H "Authorization: Bearer $(gcloud auth application-default print-access-token)" \
    -d '{"display_name": "Billing tools"}'
```

**The credentials.** The shell runs `gcloud auth application-default print-access-token` and places the resulting token after `Bearer` in the `Authorization` header.

**The headers.** The endpoint defines three headers of its own, all optional. `anthropic-version` takes a string and `anthropic-beta` takes an array of beta names; this request sends both. The third, `anthropic-workspace-id`, takes a string. Anthropic's Google Cloud example leaves it out, and the workspace appears in the URL as `$ANTHROPIC_GOOGLE_CLOUD_WORKSPACE_ID`.